For its live sports-commentary widget, a PHP site streams Claude's text as it is generated. The developer passed a Guzzle client under `'transporter'` on the streaming call, and the time limit was ignored. After a change of key, the commentary arrived in one lump at the end.

Both symptoms come from how `createStream()` works in the Claude API PHP SDK. Per request, it ignores `'transporter'` and reads `'streamingTransporter'`. That Guzzle client also needs `'stream' => true`. Without it, nothing arrives until the whole response has, and the timeout limits the entire stream.

```php
use GuzzleHttp\Client as GuzzleClient;

$options = [
    'streamingTransporter' => new GuzzleClient(['timeout' => 5.0, 'stream' => true]),
];
```

The array goes to `createStream()` as `requestOptions: $options`. Set up this way, the five seconds limit only the wait for the response to start; a mid-stream stall needs `'read_timeout'` on the Guzzle client as well.